**I assumed admin endpoints skip `anthropic-version`. Also, what should I log when a spend limit call fails?**

That assumption doesn't hold for the Claude Enterprise Spend Limits API: every request must send the `anthropic-version` header. With cURL you add it yourself, next to the `x-api-key` header that carries your Enterprise Admin API key. The SDKs and the `ant` CLI send `anthropic-version` for you.

For failures, no special parser is needed, since error responses follow the standard Claude API error shape. Log the `request_id` found in the response body. That identifier is what you quote when you contact support about the failed call.